Enabling a connector for the whole organization is not enough for an employee to use it in Claude Cowork on Claude Enterprise. Connectors give Claude access to work tools like M365, and two further conditions apply after an admin turns one on org-wide. The employee's role has to include that connector, and the employee has to link their own account, unless the organization has set up managed authorization through its identity provider. Together these conditions are called the three-gate model.